**Q: I assume deleting an imported chat in Claude Desktop on 3P is harmless if I'm about to reimport it from a new export. Correct?**

It isn't harmless. Deleting an imported chat or task deletes anything that you added to it since the import. Deleting a chat also deletes the live artifacts, designs, and slide decks made in that chat. Importing the new export file doesn't bring back what you made or changed on the new device.

Before you delete, save a copy on the new device of each live artifact, design, or deck that you need: export designs and decks to files, and save live artifacts as PDFs. Open every copy to check that it has what you need, then delete the chat or task.